Mid-sweater, a knitter's chat with a pattern helper is about to switch from Claude Opus 4.8 to Claude Opus 5.6. The developer's idea is to hand the new model only the last few messages, with the old stitch counts corrected in place.

Both shortcuts go against the migration rules for Claude Opus 5.6. When a conversation changes models, keep sending its full history, whichever model it started on. Apps that use compaction should also leave room for long summaries.

A second rule covers editing. Earlier turns must stay unchanged, and every thinking block (the part of a response that carries the model's thinking) must be sent back. It applies when coming from Claude Opus 5.5, 5, 4.8, 4.7, 4.6, 4.5, 4.1, Claude Sonnet 5.5, or Claude Sonnet 5; Claude Sonnet 5.6 is the one starting model without this step. The corrected stitch counts therefore cannot overwrite old messages.